**Why is Haiku the suggested pick for a tree of ticket classifiers on the Claude API? Seems like an oddly specific recommendation.**

The reason is speed. In a hierarchical setup, a top-level classifier picks a broad category and a sub-classifier refines it, and running multiple classifiers can increase latency. Anthropic therefore recommends building this design with Haiku, its fastest model. In the Python SDK, that means a setting such as:

```python
DEFAULT_MODEL = "claude-haiku-5-5"
```

In exchange for the added latency, each parent path can have its own prompt. The Billing Questions branch and the Technical Issues branch each get instructions written for their own context. That more targeted classification can improve accuracy and handle customer requests with more nuance.